**Q: The Deid plugin for Claude lists both "Deid" and "deid". Are those two separate pieces?**

Yes, they are two components, and their names differ only in the capital letter. The first, Deid, is listed as running on your computer. The second, deid in lowercase, is described as being for work on a document that holds personal information, done through the Deid application. Both come included in the roselabs plugin, whose overall job is to give Claude a document's text with placeholders in place of names and other personal information, then restore the originals in Claude's answer. The Deid application on a Mac is required.